The `claude_project_sharing_updated` activity in the Claude Compliance API feed (`GET /v1/compliance/activities`) records that a Claude project's sharing settings were updated. Alongside `claude_project_id`, it carries `audience`, an array of `Public` or `Organization` objects. An entry with `type` `"public"` marks the sharing audience as public. An entry with `type` `"organization"` means the project is visible to members of the owning organization. If the array is empty, the project is visible only to the user who created it.